# How to turn on the Compliance API and create a key in Claude Enterprise

These steps apply to a Claude Enterprise organization that is not linked to a parent organization. The Compliance API lets the organization programmatically pull its activity feed events, chat data, and file content across all its Claude deployments. In linked organizations, the API is enabled at the parent level instead.

**1. Find the Primary Owner.** Enabling the Compliance API is reserved for this one role. Nobody else in the organization can switch it on, and nobody else can switch it off later.

**2. Enable the API.** The Primary Owner opens Organization settings > API and turns on the Compliance API toggle.

**3. Create a key.** Keys are made on that same page. Under Keys, click "+Create key". This step does not have to fall to the Primary Owner, because Owners can also create keys. A key that an Owner creates here is limited to that Owner's own organization.

**4. Start pulling data.** The endpoints are described in the Compliance API documentation on Claude Platform Docs.

Before assigning these steps to a colleague, check what that person's role can see:

| Role | Organization settings > API page | Compliance API toggle |
|---|---|---|
| Primary Owner | Visible | Can turn it on or off |
| Owner | Visible | Not shown |
| Admin | Not visible | Not shown |

An Admin cannot carry out steps 2 or 3, since the page where both happen is hidden from that role.